# Decision Guide: Allowing or Disabling Rate Chats on a Claude Team or Enterprise Plan

A Primary Owner or Owner of a Claude Team or Enterprise plan controls whether organization members can send feedback to Anthropic with the thumbs up / down button. The control is the **Rate chats** setting, found under **Organization settings > Data and Privacy**. Three facts about feedback inform the choice.

**Feedback opens the door to training.** When a user of an Anthropic commercial product explicitly reports feedback or bugs, Anthropic may use their chats and coding sessions to train its models. The thumbs button is one example of such a report. The same permission arises when someone otherwise chooses to let Anthropic use their data.

**Identifiers are detached first.** User IDs and customer IDs are de-linked from the feedback before Anthropic uses it. The feedback is also not merged with the member's other conversations with Claude.

**Connector content is excluded unless it was copied in.** Feedback data leaves out raw content from connectors such as Google Drive, including both remote and local MCP servers. Material that was directly copied into the conversation may be included.

| The organization's preference | Action |
|---|---|
| Members should be able to report good and bad responses to Anthropic, with possible use in training | Leave feedback available |
| Members should not submit feedback to Anthropic through the thumbs button | Disable it with Rate chats |
| Feedback stays available, and members work with connectors | Tell members that text copied into a chat may be included in the feedback |